For iPhone and iPad users whose organization manages those devices with Microsoft Intune, Anthropic offers a managed Claude app. It is delivered as a separate Claude app with its own listing. The two device types that Anthropic named in its October 5, 2026 changelog entry are the iPhone and the iPad, and the app's name is Claude for Intune.